The `cold-start-interview` skill of the corporate-legal plugin, in Anthropic's claude-for-legal repository, adds a review step before the practice profile is written. Claude is told to list questions that were skipped or answered with placeholders, especially the seed documents for each active module, and say: "Before I write your practice profile, here's what's still open: [list]. Want to fill any of these now, or leave them as placeholders?" It then waits. The skill forbids writing a profile with silent gaps.